**Syntax for caching the advisor's prompt?**

*Using the beta advisor tool in the Claude API. Can the advisor model's prompt be cached, and for how long?*

Add the optional `caching` field to the tool definition. It is cache control for the prompt of the advisor, the higher-intelligence model that your main model consults, and it takes the same shape as a cache breakpoint:

```json
{
  "type": "advisor_20260301",
  "name": "advisor",
  "model": "claude-opus-5-6",
  "caching": {"type": "ephemeral", "ttl": "5m"}
}
```

The `ttl`, or how long the cache entry lives, accepts two values: `"5m"` and `"1h"`. Leave `ttl` out of the object and it defaults to `"5m"`.